**How to run `setup init` for an MCP tunnel with Docker Compose**

These steps provision an MCP tunnel on Claude Platform, where the feature is in research preview. The `setup` binary lives in the `mcp-proxy` image, and Compose runs it with `docker compose run --rm setup <subcommand>`.

1. Make the credentials available to the setup container. `setup init` authenticates through Workload Identity Federation (WIF). It reads `ANTHROPIC_FEDERATION_RULE_ID` and `ANTHROPIC_ORGANIZATION_ID`, plus `ANTHROPIC_WORKSPACE_ID` if you choose to set it. Supply the identity token through exactly one of `ANTHROPIC_IDENTITY_TOKEN_FILE` or `ANTHROPIC_IDENTITY_TOKEN`.

2. Give it the Claude API base URL. This value is mandatory. Pass `--api-url`, or set `API_URL` where the command can read it.

3. Choose a destination. Outside a Kubernetes pod, `--output` has to be stated. It takes the form `dir:/path` or `k8s-secret:NAME`.

4. Set an initial `--token-version`. The flag has no default; the Compose example and the Helm chart both start at `1`.

```bash
docker compose run --rm setup init \
  --api-url="$API_URL" \
  --output=dir:/path \
  --token-version=1
```

Replace `/path` with the directory that should hold the results.

When the tunnel token later needs to be rotated, run the same command with a different `--token-version`, such as `2`. The string exists for change detection, so a value that differs from the previous one is what triggers rotation on the re-run.